**I'm new to Claude and my team uses Microsoft Foundry hosted on Azure. Which model should I look at if I want Claude to reflect on each tool result before its next step?**

Look for interleaved thinking, which is Claude's reasoning between tool calls. On Microsoft Foundry (hosted on Azure), seven models have it available through the Messages API with no beta: Claude Opus 5.5, Claude Opus 5, Claude Opus 4.8, Claude Sonnet 5.6, Claude Sonnet 5.5, Claude Sonnet 5 and Claude Haiku 5.5.

With any of those seven, interleaved thinking comes as part of adaptive thinking and is on by default in the Messages API. Check which hosting option your deployment uses, because Microsoft Foundry (hosted on Anthropic) has a separate, longer list.